An `mcp_toolset` entry in `tools` and a matching entry in `mcp_servers` together give an agent in Claude Managed Agents (beta) the GitHub MCP tools. The server entry supplies the URL and a name, and `mcp_server_name` refers to that name. The agent definition holds no auth, since the credential arrives later through the session's `vault_ids`. In TypeScript:

```ts
const agent = await client.beta.agents.create({
  name: 'GitHub Agent',
  model: 'claude-opus-5-6',
  mcp_servers: [
    { type: 'url', name: 'github', url: 'https://api.githubcopilot.com/mcp/' },
  ],
  tools: [{ type: 'mcp_toolset', mcp_server_name: 'github' }],
});
```